# Troubleshooting MCP servers and clients (protocol version 2026-07-28)

These entries apply to Model Context Protocol (MCP) servers and the AI applications that connect to them.

**The model ignores usage advice that the server supplies.**
Check where the advice lives. Text in the `description` of `serverInfo` is intended for display and logs, not for the model. Move whole-server guidance, such as the order of tool calls, to the `instructions` field of the `server/discover` result.

**The advice is in `instructions`, and the model still breaks a rule.**
The protocol allows for this outcome. The application can put `instructions` into the model's context, but the model might not see or follow them. Any permission or limit that matters needs a check in the server's code.

**A retrieved prompt has no effect on the conversation.**
A prompt is an instruction template, and `prompts/get` returns it as messages. Adding them to the conversation is the application's job. Confirm that the client reads `messages` from a result of this form:

```json
{
  "resultType": "complete",
  "description": "Guide through vacation planning process",
  "messages": [
    { "role": "user", "content": { "type": "text", "text": "..." } }
  ],
  "_meta": {
    "io.modelcontextprotocol/serverInfo": {
      "name": "travel-server",
      "version": "1.0.0"
    }
  }
}
```

**A logged request lacks version or client details.**
Every request carries the protocol version and client capabilities in `_meta`. In a `prompts/get` request, `_meta` sits inside `params` and uses prefixed keys. `clientInfo` is an object with `name` and `version`. Compare the log with this excerpt:

```json
{
  "_meta": {
    "io.modelcontextprotocol/protocolVersion": "2026-07-28",
    "io.modelcontextprotocol/clientInfo": {
      "name": "example-client",
      "version": "1.0.0"
    },
    "io.modelcontextprotocol/clientCapabilities": { "elicitation": {} }
  }
}
```